Priya writes internal tools for a furniture wholesaler. Her product picker, shown inside Claude conversations, loads its helper library from esm.sh, and what the sales staff see is a blank rectangle with no error message.

Her picker is an MCP-app widget, which runs in a sandboxed iframe inside the host (Claude Desktop or claude.ai). Anthropic's `build-mcp-app` skill, part of the `mcp-server-dev` plugin, lists this symptom in its iframe sandbox reference and names the root cause: the `script-src` directive of the Content Security Policy (CSP) blocks esm.sh from fetching the transitive `@modelcontextprotocol/sdk` dependencies. The skill's fix is to inline the `ext-apps/app-with-deps` bundle into the widget's HTML. That bundle is a self-contained browser build from the `@modelcontextprotocol/ext-apps` package, so once it sits in the page Priya's picker has no need to fetch those dependencies through esm.sh.